# Design note: the MCP Inspector's file store and its alternatives

The MCP Inspector falls back from the OS keychain to one of two secret stores: `file`, a `secrets.json` on disk, or `memory`, which lasts only for the session. Several rules follow from process boundaries and from what a disk will keep.

**Containers.** Writing a file is pointless when it lands in a container's writable layer, which would be lost anyway. For that reason a container with no keychain uses `memory` when its secrets directory is not on a mounted volume. Once a volume backs that directory, the file store is selected and secrets outlive a restart.

**The `mcpdo` exception.** `mcpdo` is the experimental connection client installed as a second binary. Its daemon and its commands are different processes, so `memory` is never its fallback. It uses the file store.

**Location.** The path is resolved in three steps:

| Condition | File |
| - | - |
| `MCP_INSPECTOR_SECRET_FILE` is set | That path |
| Otherwise, `MCP_STORAGE_DIR` is set | `secrets.json` inside it |
| Neither is set | `~/.mcp-inspector/secrets.json` |

The default is a sibling of `~/.mcp-inspector/storage`, the storage directory, and not part of its contents.

**Sharing between processes.** Running the CLI while a web session is open is safe. Each Inspector serializes on a lock kept beside the file, and confirms every write by reading it back.

**Permissions.** The file is written with mode `0600`, and startup tightens the mode again. When that fails, for example because another user owns the file or the mount is read-only, both the log and the settings footer report it.